# Briefing: the Acme Insurance policy manual in Claude Cookbooks

Anthropic's `claude-cookbooks` repository on GitHub offers code and guides for developers building with Claude. Among its files is `cost_optimization/assets/policy_manual.md`, a piece of sample data written as an internal auto claims adjudication manual for Acme Insurance, a made-up company. Adjudication here means deciding whether and how a claim is paid. The manual carries the document ID CLM-ADJ-2024.3 and an effective date of January 1, 2024.

The manual closes with Section 8, "Regulatory & Timeline Requirements." After a short statement of general standards, four topics follow:

- **State Timeline Matrix (8.2).** A table lists claim deadlines for CA, TX, FL, NY, IL, GA, PA and MI, with a default row for states it does not name.
- **Clock Management Rules (8.3).** These explain when the "proof of claim" clock starts, what an adjuster sends when a decision will be late, and how interest penalties on late payments are coded.
- **Record Retention (8.4).** The manual keeps claim files for 7 years after closure and lets litigation-hold notices override that schedule.
- **Complaint Handling (8.5).** Written complaints are logged in a Complaint Register within 24 hours and escalated to the Claims Supervisor.

Although the table names real states and reads like an operating document, its day counts, interest rates and retention periods are sample content. They belong to a fictional insurer's handbook and are not authoritative guidance on what any state requires.